Students in an online music class complain that the backing track their teacher's Windows app plays keeps stuttering. The app's maintainer feeds the track through a Zoom Video SDK virtual microphone. According to the "Send Raw Audio" example in the Zoom plugin of anthropics/knowledge-work-plugins, choppy audio is caused by inconsistent send timing, and the fix is precise 20 ms intervals.

The method is to record `startTime` at the top of each loop pass, send the chunk, measure how long that took, and sleep only for what remains of the 20 ms:

```cpp
auto chunkInterval = std::chrono::milliseconds(20);
// ... send chunk ...
auto elapsed = std::chrono::steady_clock::now() - startTime;
std::this_thread::sleep_for(chunkInterval - elapsed);
```

Subtracting `elapsed` means the time spent reading and sending a chunk counts toward the interval.